**Where is Verity by Codacy's knowledge graph, and what's in it?**

The project knowledge graph is located at `.verity/memory/`. It is made of typed nodes and edges, and these cover decisions, patterns, security constraints and gotchas. In the Verity by Codacy plugin, listed in the Claude marketplace, the component that works with the graph is called `memory`. It supports three actions: browsing the graph, querying it and extending it, so it can add to the graph as well as read from it. Its description gives pulling prior context on files as one use.